**RFC 9728 in MCP authorization**

RFC 9728 specifies Protected Resource Metadata (PRM), one of the standards that Model Context Protocol (MCP) authorization builds on for HTTP-based transports. After an MCP server answers an unauthenticated request with `401` and a `WWW-Authenticate` header, the MCP client fetches the PRM document, which provides `authorization_servers` and `scopes_supported`. For an example server at `http://localhost:3000/mcp`, this request retrieves it without a token:

```bash
curl http://localhost:3000/.well-known/oauth-protected-resource/mcp
```